**Is "high" the default effort on every Claude 5 model?**

*I never set effort because I remember it defaulting to high. Still safe for Claude Opus 5.5?*

That memory fits Claude Opus 5, where a Messages API request without `output_config.effort` runs at `high`. Claude Opus 5.5, Claude Opus 5.6 and Claude Sonnet 5.6 default to `medium`. These three models always think, and effort is the setting that controls how deep the thinking goes, so an unchanged request moved from Opus 5 to Opus 5.5 drops from `high` to `medium`. State the level in the request body if you want `high` there:

```json
"output_config": {"effort": "high"}
```